**A mandatory place and an optional unit, expressed as Go tags**

Weather lookups always need a place, while the temperature unit can be left out. In the Claude Go SDK's beta tool runner, which derives a tool's schema from struct tags and runs the tool for Claude, the place gets this tag:

```go
`json:"location" jsonschema:"required" jsonschema_description:"The city and state, for example, San Francisco, CA"`
```

The unit has no `required` and gets this one:

```go
`json:"unit,omitempty" jsonschema:"enum=celsius,enum=fahrenheit,description=Temperature unit"`
```

These tags sit on the string fields `Location` and `Unit` of Anthropic's example struct, `GetWeatherInput`.